**Q: Does Anthropic's C# SDK come with a client for Foundry? I'm pinned to 10.0.1 and wondering whether I have it.**

The SDK has a Foundry client, but it arrived one release after yours. Version 10.1.0 of the Anthropic C# SDK added it, and that was the only feature listed for the release. The dates can be confusing, because 10.1.0 and 10.0.1 were both released on 2025-11-18. Upgrade to 10.1.0 or later to get the Foundry client. The 12.0.0 release on 2025-12-10 also listed the Foundry client among its features, but 10.1.0 was the release that listed it first.